The `content_block_start` event for a `tool_use` block in a Claude Messages API stream identifies the tool call without yet supplying its arguments. It holds the call's `id` and the tool's `name`, while `input` is the empty object `{}`. The real input follows in later `content_block_delta` events.

```sse
event: content_block_start
data: {"type":"content_block_start","index":1,"content_block":{"type":"tool_use","id":"toolu_01T1x1fJ34qAmk2tNTrN7Up6","name":"get_weather","input":{}}}
```